**Planning around OAuth endpoints that can still change**

A team about to build on Anthropic's OAuth linking flow should expect that an endpoint, a parameter or a behavior it relies on can differ later in the beta, and should weigh that the software might not suit production use. Two sets of terms govern it: the team's own agreement with Anthropic, such as the Commercial Terms of Service, and the Service Specific Terms. These conditions apply because Claude Platform OAuth is prerelease software, designated a Beta Service.